Months ago, a property-management startup installed a process on its server to pick up agent jobs. Now it wants the tenant-support agent to keep notes on each building, and a wrapper script written in-house is what starts that process.

The notes belong in memory stores, part of Claude Managed Agents (beta on the Claude API). In a self-hosted sandbox the worker, the process that claims work items and runs sessions, must be one that mounts memory stores. Two kinds qualify:

- the `ant` CLI, version 1.33.0 or later
- `EnvironmentWorker` from the Python, TypeScript, or Go SDK

The team first confirms that its worker is on this list, upgrading `ant` if it is older than 1.33.0. Then it revisits the wrapper script. When your own code launches the worker, that code must forward the work item's secret to the worker.